**Starting, previewing and viewing a screen share in a Zoom React app**

Three screen share jobs are handled in the Zoom plugin's full `@zoom/videosdk-react` example. Starting a share and previewing it locally both rely on values from `useScreenshare()`:

```tsx
const { ScreenshareRef, startScreenshare } = useScreenshare();

<LocalScreenShareComponent ref={ScreenshareRef} />

<button onClick={() => startScreenshare({ audio: true })}>
  🖥️ Share Screen
</button>
```

Viewing active shares is conditional. Nothing is drawn for them until the `screenshareUsers` array, returned by `useScreenShareUsers()`, has a length above zero. At that point every `userId` in it gets a `ScreenSharePlayerComponent`, all wrapped in `ScreenShareContainerComponent`.